Marta chairs a biology department, and her colleagues keep forwarding her prompts they found online for writing syllabi. Each one works once and then falls apart on the next course. She wants a shared way of thinking about AI that suits lecturers, the instructional designer down the hall, and herself as the person leading the group.

The Claude Academy course "AI Fluency for educators" is aimed at all three roles: faculty, instructional designers, and education leaders. It helps them apply the 4D AI Fluency framework, whose four parts are Delegation, Description, Discernment, and Diligence, to three areas of their work: course design, learning materials, and teaching practice. Marta can take the course herself and point her lecturers and the designer to it, so the whole department works from one framework when planning courses and producing materials with AI.